A site reliability engineer named Devon maintains an older Windows service on .NET Framework that streams Claude's replies. He has two items on his list: the profiler shows more allocations than he likes, and he wants to see from code whether the organization's exported traces are arriving.

Version 13.20.0 of the Anthropic C# SDK, released on 2026-12-10, addressed both. It made the client allocate less when streaming on .NET Framework and less when deserializing models, meaning the SDK's typed objects read from JSON. It also added `delivery_health.traces` to telemetry destinations, which were in beta at that point.

If Devon upgrades further, one later change matters. Version 13.22.0 (2026-12-16) removed deprecated fields from beta telemetry destinations, so `last_error`, `last_error_at` and `last_success_at` are read under `delivery_health.traces` instead of directly under `delivery_health`.